**Problem report: a Go tool handler received input that doesn't match its schema**

*What was seen.* A team runs a weather-lookup tool through the streaming tool runner, a beta feature of the Claude API Go SDK that builds each message and executes its tool calls automatically. The team has set `EagerInputStreaming` on the tool. Its handler, the function that carries out the tool call, read a city field without checking it and failed when the input didn't fit the tool's input schema.

*Setup.* The runner was created in the usual way, with `tools` as a `[]anthropic.BetaTool` and `params` as a `BetaMessageNewParams`:

```go
runner := client.Beta.Messages.NewToolRunnerStreaming(tools, anthropic.BetaToolRunnerParams{BetaMessageNewParams: params, MaxIterations: 5})
```

*Cause.* The team had assumed that the runner compares tool input with the schema before it calls the handler. The runner performs no such validation, so that job belongs to the handler.

*Fix.* The handler now checks its input first and uses the city field only after the check passes.

*A related point to confirm.* Setting `EagerInputStreaming` on a runner's tool takes a second entry besides the one in `tools`. The program also puts a `BetaToolParam` in `params.Tools`. That entry carries the `EagerInputStreaming` field together with three values taken from the tool: its `Name()`, its `Description()` and its `InputSchema()`. The weather tool therefore shows up in two places, once in the `tools` slice passed to `NewToolRunnerStreaming` and once in `params.Tools`.